**Telling a refusal from a server failure during approval**

An authorization in the Claude Platform OAuth beta can end without approval because of the person or because of the server. If the person said no, or isn't able to approve that request, the browser returns to your redirect URI with `error` set to `access_denied`. A processing failure inside the authorization server, `auth.claude.com`, calls for inviting the person to make another attempt, and your app recognizes it by the value `server_error`.